**Checking whether a provider or variable has disabled Claude Code features**

If a Claude Code feature seems to be missing, the cause can be the provider in use or an environment variable such as `DISABLE_TELEMETRY`, since either can switch features off. Claude Code reports this situation in a dedicated row, which a user sees by running `/status`. The row first appeared in Claude Code 2.1.326 on November 16, 2026.